At a logistics firm, Amara extracts fields from shipping notes with Claude and needs replies in a fixed format that her code can parse. She has found two old snippets in the company wiki. One passes the format in `output_format` and the other in `output_config`, and she can't tell which matches her library.

Both snippets concern Structured Outputs, and the difference is the version of the Anthropic TypeScript SDK (anthropic-sdk-typescript). Version 0.69.0, released on 2025-11-14, added support for the structured outputs beta. Version 0.72.0, released on 2026-01-29, added Structured Outputs in the Messages API and migrated to sending the message format in `output_config` rather than `output_format`.

On 0.72.0 or later, Amara follows the `output_config` snippet. The `output_format` one reflects the approach from before that migration.